Reading a Claude API request tells you its thinking mode by the kind of depth control it carries. With `thinking.type` set to `"adaptive"`, a level such as `"high"`, placed in `output_config.effort`, sets the depth of adaptive thinking. A fixed token amount signals the older approach, which is deprecated and intended for earlier Claude models where adaptive thinking isn't available. That older approach is called extended thinking, and the field holding its amount is `budget_tokens`.